# Questions about the critical-path removal variable on Windows and WSL

`CLAUDE_CODE_EVEN_MORE_DANGEROUSLY_SKIP_PERMISSIONS` (Claude Code v2.1.311 or later) stops the prompt for Bash `rm` and `rmdir` on critical paths, such as the working directory itself, in `bypassPermissions` mode. Because `rm -rf ~` can then run unasked, use it only in an isolated environment whose contents you can afford to lose.

**How do I set it?** The syntax follows the shell:

```powershell
$env:CLAUDE_CODE_EVEN_MORE_DANGEROUSLY_SKIP_PERMISSIONS = "1"   # PowerShell
```

```batch
set CLAUDE_CODE_EVEN_MORE_DANGEROUSLY_SKIP_PERMISSIONS=1
```

```bash
export CLAUDE_CODE_EVEN_MORE_DANGEROUSLY_SKIP_PERMISSIONS=1   # WSL, macOS, Linux
```

The middle form is for CMD. From the same shell, run `claude --permission-mode bypassPermissions`.

**What does the registry have to do with it?** On Windows and in WSL, the variable depends on an answer from the Windows registry. That holds even when WSL doesn't take its settings from the registry.

**Startup says `has no effect while the Windows registry cannot be read for managed settings`. Must I restart?** No. Removals keep their usual prompt or denial for now, and the variable starts working without a restart if a later registry read succeeds.

**Can the query keep failing?** It can fail for an entire session in a container on a WSL2 kernel, or in WSL when Windows isn't in English or interop is off. Turn interop on if that is the cause. In the other cases, run the removals yourself.

**What if another managed settings source can't be read?** The variable stays inactive until Claude Code has read your managed settings sources successfully. When the failure is neither a registry query nor server-managed settings failing to load, ask whoever manages that source to repair it.